On a whiteboard at a crossword-publishing company, someone has sketched a shell script: clone the puzzle-checker project, drop it in a folder, paste in a token. The plan is to make an agent run it first. Claude Managed Agents takes those same three pieces of information as the description of a GitHub repository resource, which a session mounts when it is created. The Java SDK collects them on one builder:

```java
BetaManagedAgentsGitHubRepositoryResourceParams.builder()
    .url("https://github.com/org/repo")
    .mountPath("/workspace/repo")
    .authorizationToken("ghp_your_github_token")
    .build()
```

`.url(...)` identifies the repository, `.mountPath(...)` gives the location where it is mounted, and `.authorizationToken(...)` carries the GitHub token. The built object goes to `.addResource(...)` on `SessionCreateParams.builder()`, and that builder's result goes to `client.beta().sessions().create(...)`, part of the SDK's beta namespace.